Some weeks at Hank's hardware store are uneventful, and he has learned to skim any report that sounds urgent every time. He also drops to-do lists that run long. Two rules in the marketing-monday skill, the weekly growth briefing in Anthropic's Small Business plugin, address both habits. First, Claude is told not to pad a quiet week. It can write "Nothing material changed," because saying so protects the credibility of the week when something did change. Second, Claude is told not to exceed three actions, on the grounds that "Four is a to-do list nobody works." Hank's brief stays short when little happened, and even in a busy week it ends with no more than three things to do.